**Null and "no-model" rows in a per-model breakdown**

*I group our Claude Enterprise Analytics API cost report by `model`. Some rows come back with `model: null`, and older ones say `"no-model"`. Are these two separate buckets, or bad data?*

They mean the same thing, and the data is valid. When a cost or usage report is grouped by `model`, usage or cost that isn't attributed to any model appears in rows with `model: null`. Code execution and some flat fees are examples. Such rows can also have `context_window: null`.

Before November 1, 2026 (UTC), some of these rows carry `model: "no-model"` instead. Handle both values identically, for example in Python, where `row` is one report row:

```python
unattributed = row["model"] in (None, "no-model")
```